`gitFromCwd: false` is a value that the Claude Security plugin's continue-scan recipe has Claude hand on when it resumes a stopped scan in Claude Code. It applies when two conditions both hold: the `Workflow` call's `mode` is not `scan`, and `pwd` does not print the call's `scanRoot` folder. The recipe's reason is that the agents' plain git would otherwise read another folder.

```
gitFromCwd: false
```